**Admin and Billing members: when Anthropic emails them about an unlink**

Admin and Billing members of a customer's Claude organization are the people Anthropic emails when your back end unlinks that customer in Linked billing (Claude Platform OAuth, beta). Both back-end routes trigger the email: `auth.claude.com` and the Claude API. An unlink that you perform in the Claude Console triggers none. Anthropic doesn't guarantee that an email is sent or delivered, so notify the customer yourself on every unlink.